# Worked Example: Repairing a Draft Claude Code Plugin Command

Suppose the body of a draft plugin command has two lines. The first runs a plugin script with bash-execution syntax (`!` plus a backticked command), and the second uses `$1`, the first argument passed to the command.

```markdown
!`node ./scripts/analyze.js`
Deploy to $1 environment
```

The command-development skill of the plugin-dev plugin (anthropics/claude-plugins-official) flags both lines in its examples.

**Fix the path.** The relative path is wrong. The skill's general pattern for running a Node.js script that a plugin provides starts from the `${CLAUDE_PLUGIN_ROOT}` environment variable:

```markdown
!`node ${CLAUDE_PLUGIN_ROOT}/scripts/script-name.js $1`
```

For this draft, the correct line is:

```markdown
!`node ${CLAUDE_PLUGIN_ROOT}/scripts/analyze.js`
```

**Validate the argument.** Deploying to whatever `$1` contains is called risky. The skill's input validation pattern compares an argument with a regular expression in bash:

```markdown
!`echo "$1" | grep -E "^pattern$" && echo "OK" || echo "ERROR"`
```

The better form that the skill gives for deployment accepts dev, staging or prod, prints INVALID for anything else, and deploys only if the value is valid:

```markdown
Validate: !`echo "$1" | grep -E "^(dev|staging|prod)$" || echo "INVALID"`
Deploy to $1 environment (if valid)
```

**Debug the result.** The repaired script line now depends on the variable expanding. The skill suggests an echo line to verify the expansion, along with directory listings to check that the plugin's resources exist:

```markdown
!`echo "Plugin root: ${CLAUDE_PLUGIN_ROOT}"`
!`ls -la ${CLAUDE_PLUGIN_ROOT}/scripts/`
!`ls -la ${CLAUDE_PLUGIN_ROOT}/config/`
```